A `baseline` variant that is alone in `.claude/hillclimb/<flow>/` determines how the claude-api skill's eval report looks. In that state, `report.html` is purely an eval viewer: it presents a table with per-case results and lets the reader click through to transcripts. If the report came from the lite builder, `build-report-lite.mjs`, those click-through transcripts take the form of links to trace files.